To find the root cause of incidents and open pull requests with fixes, Ramp built what Austin Ray called essentially an AI SRE, or site reliability engineer. Ray, a Staff Software Engineer at Ramp, told Boris Cherny in Anthropic's Office Hours series that the work began locally: the approach was proved out there while skills, MCPs and prompts were built up. After that it was packaged into a container, with safeguards and guardrails. The tool is called On-call Assistant, and Claude Code has been what it runs on from the start.